**Are the MCP field names the same in every SDK?**

*I'm porting a Python agent setup to Go, and a teammate is doing C#. Is `mcp_servers` spelled identically?*

No, the casing depends on the language. For Model Context Protocol (MCP) configuration in Claude Managed Agents (beta), the names map like this:

| Field | Java, PHP | C# | Go |
| --- | --- | --- | --- |
| `mcp_servers` | `mcpServers` | `McpServers` | `MCPServers` |
| `mcp_server_name` | `mcpServerName` | `McpServerName` | `MCPServerName` |
| `default_config` | `defaultConfig` | `DefaultConfig` | `DefaultConfig` |
| `permission_policy` | `permissionPolicy` | `PermissionPolicy` | `PermissionPolicy` |

Watch the acronym in particular: Go capitalizes all of `MCP`, while C# writes `Mcp`. For `DefaultConfig` and `PermissionPolicy`, C# and Go agree.